**My runner's last reply ends mid-sentence. Will another turn follow?**

*Streaming tool runner, Python, Claude API. The text answer was truncated and I'm waiting for the remainder to show up.*

No further turn follows for it. In the streaming Python tool runner (`client.beta.messages.tool_runner(..., stream=True)`, beta), a truncated text answer is simply the final message. What `stream.get_final_message()` returns for that turn is the result you have.

Read the message's `stop_reason` to see how the turn ended. Only `tool_use` and `pause_turn` mark a turn that continues. If you keep a mirrored history, append the truncated assistant turn, stop there, and leave `runner.generate_tool_call_response()` uncalled, because that method executes tools. The runner's own resuming, available from `anthropic` 1.1.0, applies to `pause_turn`.